**Checklist: a plugin works in your Claude Code session but scores low in evals**

A run of `claude plugin eval` (Claude Code v2.1.269 or later) doesn't see the setup that your everyday sessions have. When a case fails only under evaluation, go through these five differences.

1. **Does the behavior rely on personal configuration?** Your user settings file, hooks, `CLAUDE.md` files, MCP servers, other installed plugins, memory and skills are all absent from the run. A skill, agent, hook or MCP server that the case needs has to ship inside the plugin under test.

2. **Does it rely on project configuration?** No `.claude/` directory, `CLAUDE.md` or `.mcp.json` loads, whether it sits above the workspace or inside it. A case's `scaffold_script` can supply only files and git state, and a configuration file that it writes still doesn't load. Directories in `add_dirs` are readable and nothing more.

3. **Does it read an environment variable?** Most of your shell environment is withheld. Only an allowlist and `EVAL_*` variables get through, so export any other setting the plugin needs, such as a toolchain option, under an `EVAL_*` name.

4. **Is the machine managed?** Restrictions in managed settings that an administrator deployed remain in force inside a run. A managed machine and an unmanaged one can give different results because of that policy.

5. **Does the skill end by publishing an artifact?** The Artifact tool is off during evals. Graders, the pass/fail checks on Claude's output, can judge such a skill only on what it produces before the publishing step.